# Code Review: Turning Off Claude Code Remote Control on Managed Computers

Remote Control is the feature that lists a local or SSH Claude Code session on a person's other devices. An administrator submitted this managed settings change with the description "Blocks Remote Control on team computers":

```json
{
  "remoteControlAtStartup": false
}
```

**Comment 1: the description overstates the effect.** This key stops Claude Desktop sessions from connecting automatically. People can still turn Remote Control on for a session themselves. Use the admin console if the goal is to prevent that.

**Comment 2: placement and version.** The value has to be in the computer's highest-ranked MDM policy or managed settings file, and there it holds even when server-managed settings set the key to `true`. Don't deliver it as a user-level `HKCU` registry value. Claude Desktop v4.4212.0 or later is required.

**Comment 3: the per-computer alternative.** Someone who wants no session on their computer to connect, whether in Desktop or the CLI, can add this to `~/.claude/settings.json`:

```json
{
  "disableRemoteControl": true
}
```

Saving the file may not disconnect what is already connected. Such a session can stay connected until Remote Control is turned off for it.

**Comment 4: fix the rollout notes.** The draft tells people to type `/remote-control` to disconnect. In a Desktop session that connected when it started, that command leaves the feature on and shows `Remote Control is already on. This session connected automatically when it started.` The notes should say to click **Turn off** on that line, or to turn off the session's **Remote Control** switch.